Samir, a developer whose company uses Claude's Team plan, sent a teammate a link to a debugging chat from their project. He kept working and found the fix, but the teammate still sees only the first half of the conversation.

A shared Claude chat is a snapshot of the messages sent before sharing, and later messages stay private by default. To bring the snapshot up to date, Samir opens the "Share" menu and clicks "Update" next to "New messages since last shared." The new messages are then included in the shared snapshot.

When the bug is closed and he no longer wants the link to work, he can unshare the chat. He navigates to the "Share" menu, clicks the visibility dropdown, and changes the chat from "Shared" to "Private," which disables the direct link.